**Q: I keep only the newest 20 user photos and drop the oldest whenever another arrives. Thinking gets lost constantly. Can a cap work at all?**

It can hurt less often, though never for free. On Claude API models with preserved thinking, such as Claude Fable 5.2, each `thinking` block is checked against the messages before it, so each strip is an edit, and your scheme strips with every new photo.

If a client-side cap on user-turn images is unavoidable, make what it strips a deterministic function of the append-only history, and strip down to the cap minus a headroom. Dropping from 20 to 12, for example, makes a crossing happen once every several images. Each crossing is still an edit that costs the reasoning after it. Downscaling at ingestion is the preferred alternative.